**Worked example: a first setup of the legal-clinic plugin**

Suppose a law school clinic has just installed the legal-clinic plugin from Anthropic's claude-for-legal repository, and no other legal plugin has been set up. This is how the cold-start-interview skill directs Claude to handle it.

A student types `/legal-clinic:cold-start-interview` first. The interview is written for the supervising professor, so when the user turns out not to be the supervising attorney, Claude is told to stop and redirect. The student's command is `/ramp`.

Later the professor runs it. Claude reads `~/.claude/plugins/config/claude-for-legal/legal-clinic/CLAUDE.md`, finds that it does not exist, and starts the interview. Other states lead elsewhere. A `<!-- SETUP PAUSED AT: -->` comment prompts an offer to resume from that section. `[PLACEHOLDER]` markers without a pause comment prompt a choice between starting fresh and resuming where they begin. A fully populated file is skipped unless `--redo` is given.

Claude also looks for `~/.claude/plugins/config/claude-for-legal/company-profile.md`, a profile shared among the legal plugins. Finding none, it asks the company questions, saves the answers using `references/company-profile-template.md`, and tells the professor: "I've saved your company profile — the other legal plugins will read it and skip these questions." Had the profile existed, a one-line confirmation, once accepted, would have replaced those questions.

The professor supplies the seed documents: the clinic handbook, filing guides, local court rules, intake form(s) and one scrubbed example file. Claude writes CLAUDE.md, displays the supervision choice and practice-area templates for confirmation, and offers a preview of `/legal-clinic:ramp`.